`Got:` and `Needed one of:` are the two labels in the Compliance API's missing-scope message, which has the type `permission_error`. The list after `Got:` shows the scopes that the key holds, and the list after `Needed one of:` shows the scopes that would be accepted.

```text
Missing required scopes. Got: ['read:compliance_activities'] Needed one of: ['read:compliance_user_data', 'read:org_audit']
```

Here the key has only `read:compliance_activities`, and either `read:compliance_user_data` or `read:org_audit` would satisfy the request.